RileyBot's personalized support is illustrated in Anthropic's case study by a student with dyscalculia, a math learning disability. The student struggled with a concept until RileyBot, the Claude-powered K-12 learning assistant, explained it using building blocks instead of numbers. The student's reported response was: "my teacher's been trying to explain this to me for a month, but this is the first time I've understood it."